# Troubleshooting organization and workspace errors in the Anthropic Terraform provider

These entries cover the Anthropic Terraform provider on the Claude API, where each provider block must set `organization_id` and may set `workspace_id`.

## "refusing to plan or apply"

```text
the configured credentials belong to organization 11111111-..., but the
provider is pinned to organization_id = 00000000-...; refusing to plan or
apply. Use credentials for that organization or update organization_id
```

The provider compares its credentials with `organization_id` before planning or applying, and here they disagree. Look up the intended ID with `ant auth status` or on the Claude Console's Organization settings page. Then either supply credentials for the pinned organization or correct the argument.

## "Resource belongs to another organization"

After you switch organizations, the provider can stop with this message. It doesn't always stop, so read the plan after any switch. When the plan proposes creating a resource again, applying it leaves the original resource outside Terraform.

## The provider stops because the workspace differs

Setting `workspace_id` doesn't normally move the provider into that workspace. The credential determines where the provider acts, and the argument only verifies it. Confirm the ID under Workspaces in the Claude Console, then use a credential that acts in that workspace or change the pin. One credential type behaves differently: a personal or service account key scoped to the organization does act in the named workspace, and the error in that case means the key can't use it.

## `workspace_id` alongside an admin credential

An Admin API key is an organization-level credential, and so is a federation or login token whose only OAuth scope is `org:admin`. A block that uses one of these can't set `workspace_id`. Leave only the organization pin:

```hcl
provider "anthropic" {
  organization_id = "00000000-0000-0000-0000-000000000000"
}
```